**What counts as a shared artifact in organization analytics**

A Cowork or Claude Code artifact opened up to a few named members counts as shared, and so does one made available to the entire organization or to anyone holding the link. The test is whether someone beyond its creator may open it. The Claude API's Get Artifact Activity endpoint (`/v1/organizations/analytics/artifacts`) records whether that has ever happened for a bucket's artifacts in the boolean `is_shared`.